**Every request we send to Claude through Bedrock's InvokeModel API starts with the same long system prompt. Can that be cached, and does it happen by itself?**

It can be cached, but you have to mark it. Prompt caching is supported for Claude on Amazon Bedrock's `bedrock-runtime` endpoint, the one behind the `InvokeModel` and `Converse` APIs. The method there is explicit cache breakpoints, which you place in the request yourself.

What you can't rely on is automatic prompt caching. That mode is switched on through a top-level `cache_control` field on the request, and `bedrock-runtime` does not support it. For your repeated system prompt, set an explicit cache breakpoint and leave the top-level field out.